**Q: If I'm running in auto mode, Claude skips all the QuickDesign confirmations and just generates, right?**

No. The `quickdesign` skill keeps its confirmation gates in auto mode. It reasons that auto mode reduces friction for low-cost reversible work such as file edits, research and planning, while paid AI generation is neither low-cost nor reversible.

Before any video generation, Claude shows a plan summary covering Type / Model / Duration / Cost / Script. What follows depends on the mode. In normal mode, Claude waits for an explicit "go". In auto mode, it proceeds immediately but keeps the plan visible above the bash call, so the user can kill the task before the spend completes. Either way, the plan must arrive before the bash invocation, never after it.